**The `x` key in `/workflows` and failed agents**

Selecting one agent in Claude Code's `/workflows` view and pressing `x` stops that agent alone, and Claude Code counts it as failed. This affects a later resume of the dynamic workflow. A failed agent, including one that failed at a usage limit, runs again, and completed agents that started after the failure can run again too. Stopping the entire run is treated differently: no agent is marked as failed, and the agents that were still running simply start over.